A compaction request on the Claude API (beta header `compact-2026-09-04`) summarizes every message it carries, without exception. Keep-tail compaction relies on that behavior: the application includes only the older turns in the request and withholds the recent ones. Once the API returns the summary block, the application places it in front of the withheld turns. The recent turns remain word for word because they were never submitted for summarizing.